**Design note: specifying output formats in multi-call workflows**

When one LLM response is consumed by another prompt or by code, its format matters. The Python samples in the Claude Cookbook notebook "Basic workflows" (December 2024, not production code) specify format in two ways.

**Examples inside the prompt.** The prompt-chaining example, where each step's output becomes the next step's input, calls `chain(report, data_processing_steps)` on a plain-text Q3 performance report. Its four steps extract 'value: metric' lines, convert values to percentages where possible, sort them by numerical value in descending order, and build a markdown table with Metric and Value columns. Each prompt shows a brief sample of the desired format, as the first one does:

```python
"""Extract only the numerical values and their associated metrics from the text.
Format each as 'value: metric' on a new line.
Example format:
92: customer satisfaction
45%: revenue growth"""
```

**XML tags for code to parse.** The `route` function, which sends a support ticket to a specialized prompt, needs a value that Python can look up. Its selector prompt follows a chain-of-thought design that puts the explanation ahead of the answer:

```
<reasoning>
Brief explanation of why this ticket should be routed to a specific team.
Consider key terms, user intent, and urgency level.
</reasoning>

<selection>
The chosen team name
</selection>
```

The helper `extract_xml` pulls the named tag's content from the response, and the code normalizes it:

```python
route_key = extract_xml(route_response, "selection").strip().lower()
selected_prompt = routes[route_key]
```

Because the choice is lowercased and then looked up directly in `routes`, the dictionary of route names and prompts, that dictionary's keys must be lowercase for the match to succeed.